Priya was short on disk space, so she deleted a cache folder that Claude Code uses for plugins. In her next session, a formatting helper she relied on did nothing, and she wanted to know what had broken.

The place to look is the `/plugin` panel inside a Claude Code session. Its **Errors** tab showed `Plugin "<name>" not cached at <path>`. That line means Claude Code could not find any usable copy of the plugin, and clearing the plugin cache is one way to cause it.

Version matters when reading this message. Before Claude Code v2.1.323, the same line could also show up for a plugin that was enabled only by a repository's settings and that the user had never installed. In either case, the remedy is to install the plugin from the shell with `claude plugin install`.